**Last time we tried `disableSideloadFlags`, cloud sessions wouldn't launch and Claude Tag lost its Slack tools. Is that still how Claude Code behaves?**

Those were behaviors of older versions. With this managed setting on, a server-delivered `--mcp-config` blocked a cloud session from starting before Claude Code v2.1.239. From that version on, the cloud session starts and Claude Code ignores those entries instead.

The Slack problem lasted until v2.1.268. In cloud sessions, the setting drops server-delivered MCP configuration at two points: at startup, and when updates arrive mid-session. Before v2.1.268, both drops also removed a Claude Tag session's Slack tools. On v2.1.268 and later, those tools are exempt from both and stay available.